Bad actor mode in the breakdown-diagnosis skill of the Claude for Manufacturing plugin ranks assets by downtime and failures over a time window. It directs Claude to state that window and to check that every asset has data across all of it. The skill's example is an asset commissioned two months into a twelve-month window, which will look better than it is. Claude is to report such an asset's actual coverage rather than its apparent total.